A plugin contributor notices that transaction diagrams with many token movements come out taller than simple ones, and she wants to check the arithmetic by hand.

The `tres-tx-story` skill in the TRES Finance plugin for Claude Code sizes its SVG from N, the number of non-gas arrows (outflows plus inflows). Each arrow row takes 34px of vertical space. The node centre Y is 50 + (N × 34) / 2, so arrows fan symmetrically around the node centre. The gas arrow hangs 60px below the bottom of the left wallet circle. The SVG height is node_centre_y + node_radius + 80, where the 80 covers the gas arrow, its label and padding, and the minimum height is 230px. With N = 4 and the wallet circle's radius of 46, the centre is 118 and the height is 244px.